Programmers at a film festival review entries with an assistant that must back up its summaries. Synopses are typed into a form, some press kits are PDFs hosted on filmmakers' sites, and others arrive as attachments. The developer assumed everything needed converting to a single format first.

The Claude API's citations feature takes documents in two ways. A document can sit directly in the message as base64, text, or a URL, or it can be uploaded beforehand through the Files API and referenced by `file_id`, the `id` that the upload returns. The options depend on document type:

- Plain text: inline (`source` type `text`) or by `file_id` (type `file`).
- PDF: base64-encoded data (type `base64`), a URL (type `url`), or `file_id` (type `file`).

Synopses can therefore go inline, hosted kits by URL, and attachments as base64 or uploads, each with `"citations": {"enabled": true}`.